**Briefing: the Within plugin beyond its process tools**

*What is the plugin for?* According to its Claude marketplace listing, Within is meant to base answers on the way a business really operates instead of on generic guesses. The listing puts it as "how your business actually runs."

*How many tools does it list?* Within lists 21 tools. Nine of them deal with processes, and this briefing covers the other twelve.

*Which tools handle artifacts?* Four do. Two are search tools, `search_artifacts` and `search_artifact_text`. The other two are `get_artifact_content` and `get_artifact_details`.

*What are the remaining eight?* They fall outside both the process group and the artifact group, and their names sort them as follows:

- Two have one-word names: `search` and `fetch`.
- Three begin with `list_`: `list_accessible_workspaces`, `list_sessions` and `list_users`.
- Two share the prefix `get_agent_builder_`: `get_agent_builder_instructions` and `get_agent_builder_resource`.
- One stands alone: `get_capture_stats`.

*Are any names easy to confuse?* The plain `search` tool is a separate entry from the two artifact search tools, so an administrator reviewing the list should count `search`, `search_artifacts` and `search_artifact_text` as three distinct tools. In the same way, `get_artifact_content` and `get_artifact_details` differ only in their final word, as do the two agent builder tools, and Within lists each of them individually.